A design agency building a brand-copy generator considers putting its Anthropic storage bucket in a shared AWS account where several contractors have administrator-like rights. It also wants to know who deletes what.

With an Enterprise Frontier Safeguards (EFS) bucket, account access carries real reach. Anyone in that account who can create IAM roles, or who holds wide S3 and KMS rights, is able to read transcripts, review files and file metadata, delete files, and cut off Anthropic's access. The agency should weigh this before sharing the account.

For a record of deletions, it turns on CloudTrail data events for the bucket. Each delete that a role makes then produces an event naming the role and its source identity. Files that disappear through lifecycle expiry are absent from those events, so the trail won't account for them.